**`sslmode=verify-full` in the Claude apps gateway Postgres URL**

`sslmode=verify-full` is the query parameter at the end of the Postgres connection string in the Claude apps gateway AWS example. With it, the gateway encrypts its connection to Amazon RDS and checks both the chain and the hostname of the server's certificate. `PGPASS` is the generated master password and `DB_HOST` is the instance's private endpoint.

```bash
GATEWAY_POSTGRES_URL="postgres://gateway:${PGPASS}@${DB_HOST}:5432/claude_gateway?sslmode=verify-full"
```